A ferry operator has a timetable chatbot today and plans a rebooking agent for next season. Both will repeat the same route data to Claude, and the developer wants one platform where reuse of that data works for both styles of app.

Prompt caching lets the API resume from a stored prompt prefix, and three platforms provide it through two APIs. They are the Claude API, Claude Platform on AWS, and Claude Models on Google Cloud (Anthropic managed). Each has caching on the Messages API, with Available status, and on Managed Agents, with Beta status, for all models.

On any of the three, the chatbot's Messages API requests opt in with `cache_control`, at the top level or on blocks. The agent on Managed Agents gets caching without opting in, with a 5-minute entry lifetime by default.